If a query for older events returns nothing from before a certain date, that date may be the day the organization first enabled Anthropic's Compliance API. Recording begins then, and prior activity is not filled in afterward. This is the no-backfill rule of the Activity Feed. Entries dated earlier can still appear in one case: Access Transparency events, which are captured for enrolled organizations even when the Compliance API is turned off.